**Decision guide: will my plugin's tool change survive sec-default?**

This guide is for authors of Claude Code plugins that a person installs, which run in the `user` tier, on sessions where the built-in sec-default mod is seated.

**You reword a built-in tool at `tool.list`.** The rewording normally stands, because tools that are not the organization's are left as the user tier left them. If an organization's `prepend`-tier plugin hooks `tool.list`, it does not: that plugin's additions look the same as what the engine built, so each listed name keeps the organization's entry.

**You add a tool whose name resembles the organization's.** A name without `mcp__` that reads as an organization tool once its words are joined, such as `McpCorpExport`, is dropped. A name that differs from one the organization's tiers list only in case or in how words are joined is dropped too. Names with `mcp__` are not subject to the joined-words reading, so that comparison does not take `mcp__corp_tools__x` for a tool of `corp`.

**You registered a tool earlier.** Its entry carries `registeredBy`, and it is left out for as long as the `tool.register` rule would refuse it. An `allowedMcpServers` setting arriving mid-session removes it, and it returns when the list goes. With no policy to read, or if the hook fails, it is left out. Servers a person configured, built-ins and organization plugins are unaffected.

**You change a permission verdict at `tool.check`.** Tightening is allowed. Loosening is possible only for the plain prompt where no permission policy is set. For a deny or any other ask, a more permissive decision, a new reason or a change to what the verdict names causes a second dispatch past the user tier, whose verdict wins unless the chain's answer is stricter.